**Q: Sign-in is disabled for our whole Claude for Government tenant. I assumed there's a switch a tenant admin can flip to turn it on. Where is it?**

There is no such switch on your side. Claude for Government disables sign-in for everyone in two situations: while Anthropic is still finishing the initial setup of your tenant, and when Anthropic has deactivated the tenant. In both cases only Anthropic can change the state, so no setting available to an administrator will lift it. You can tell when the initial setup is over, because it is finished once a tenant administrator is able to sign in. Members also need at least one verified email domain on the tenant before they can sign in.